**No betas allowed in our production build. If I send a reminder as an ordinary system message, can I strip it out on the following request?**

No. Without the `mid-conversation-system-clear-at-2026-08-21` beta header, the Claude API has no self-clearing reminder, so you send a plain system message and leave it in place:

```json
{
  "role": "system",
  "content": "Run the linter before you report that a task is done."
}
```

On models with preserved thinking, deleting or rewording it makes the thinking after it invalid. The cost of this route is that the message never clears, so reminders pile up as the conversation grows. If the model takes no system messages at all, put the reminder in a text block in the user message.